A developer at a travel agency has built a chat assistant that calls Claude through Google Cloud's Vertex AI. Testers keep reporting that the app has frozen: they ask for an itinerary, a loading spinner appears, and nothing else happens for a long stretch. The app is working, and the cause is the standard request pattern. Her server sends the user's message to Claude and waits for the complete response before sending anything back to the browser. Claude's responses can take 10-30 seconds to generate, and for that entire time the user has no feedback that anything is happening. The fix is response streaming, in which text reaches the user chunk by chunk as Claude generates it. In the Python SDK, she enables it by adding `stream=True` to her `client.messages.create` call.